Twenty is the ceiling on how many iterations you can request for an outcome, a rubric-graded goal, in Claude Managed Agents (beta). Developers who specify nothing get the default of 3. To allow an agent more passes at meeting the rubric, add an optional integer to the `user.define_outcome` event, up to that maximum of 20. The field that takes the number is `max_iterations`.